Kenji deployed company rules for Claude Code to an engineering consultancy's machines, but on one running v2.1.242 or later, `/status` in the CLI doesn't mention his source on any line. His next check depends on how those managed settings were delivered.

For a managed settings file or an MDM policy, he confirms two things: it sits at the location for that operating system, and it contains a policy key. The file belongs at `/Library/Application Support/ClaudeCode/managed-settings.json` on macOS, `/etc/claude-code/managed-settings.json` on Linux and WSL, and `C:\Program Files\ClaudeCode\managed-settings.json` on Windows.

For server-managed settings, which come from claude.ai or a gateway, he opens a shell on the developer's machine and reads the fetch outcome from this command, on v2.1.248 or later:

```bash
claude doctor
```